Stopping a build or a pipeline on Bitrise, the mobile CI/CD platform, can be done from an AI assistant with two tools: `abort_build` for builds and `abort_pipeline` for pipelines. Deleting all cache items is the job of `delete_all_cache_items`, and an outgoing webhook is made with `create_outgoing_webhook`. These four are among the tools shown in the Claude marketplace listing for the Bitrise MCP plugin.